The Claude Code Migration Kit's README gives a lesson from early testing about the parity referee, the check that compares a port with the old code: debug it before believing its verdicts. In one run, all reported divergences were false. They traced to two comparator bugs, one in whitespace handling and one where `JSON.stringify` converted `NaN`/`-Infinity` to `null`, and none traced to the port. The README concludes that "A referee that fails everything is usually broken, not right."